**I plan to bulk attach a Claude Tag Bundle across our Slack channels, then detach it from some. Any side effects or channels that will refuse?**

On side effects: neither request touches the Slack channel's or workspace's settings. Attaching a Bundle leaves them as they are, and so does detaching it.

On refusals: on-call setups are the exception to plan for. Attach and detach both return `400` when the Bundle is the on-call Bundle, and both return `400` when the channel or workspace is one that an on-call setup manages. Leave those out of your batch or handle the `400` for them. All of this concerns the Claude Tag API, which is in beta and open only to Claude Enterprise organizations.